*I'd guess that training way more people meant Section's delivery costs went up too. True?*

Section's COO said the opposite. In Anthropic's case study, Taylor Malmsheimer stated: "We'll 8X the number of employees we upskill this year, yet we're spending less on delivery and administration costs than we did last year." The 8X was her projection for the year in which she spoke, and the cost comparison was with the year before. She offered it as a sign that the results of using AI, including Claude, were already showing up in the business model of Section, a company that trains workforces on AI.